An empty `/workspace` on a follow-up message is the side effect of polling from several hosts: each NVIDIA OpenShell sandbox belongs to the gateway of a single host, and a different host may claim the next message. Multiple hosts are still a working arrangement. Concurrency is also available on one machine, where the self-hosted environment's queue distributes sessions among pollers. In the Claude Managed Agents OpenShell demo of anthropics/claude-quickstarts, each poller is one terminal running `./start.sh`.